**I'm new to Claude Code settings. We keep one plugin marketplace on GitHub and another on our own git server. Could someone show me the JSON for registering both?**

Add two named entries under `extraKnownMarketplaces` in Claude Code's `settings.json`:

```json
{
  "extraKnownMarketplaces": {
    "acme-tools": {
      "source": {
        "source": "github",
        "repo": "acme-corp/claude-plugins"
      }
    },
    "security-plugins": {
      "source": {
        "source": "git",
        "url": "https://git.example.com/security/plugins.git"
      }
    }
  }
}
```

The word `source` appears twice in each entry. The outer `source` is an object describing where the marketplace lives, and the inner `source` is a string naming the type. The `github` type takes `repo`, while the `git` type takes `url`. If this is a repository's `.claude/settings.json`, Claude Code honors the entries only after the workspace trust dialog is accepted for that folder.